Every Friday, a translation agency's developer messages colleagues asking them to send over the latest files of the team's terminology plugin for his archive folder. He would like a script to collect the files and note how the plugin is set up and shared.

The Plugins API, part of the Admin API, has read endpoints for this. A Compliance Access Key holding `read:compliance_org_data` can call them for a Claude Enterprise organization as long as the Compliance API is on. The available reads are:

- Plugins: list them, or retrieve one.
- Versions: list a plugin's versions, retrieve one, or download a version's files.
- Setup: list a plugin's installation settings, and list its shares.
- Marketplaces: list plugin marketplaces, or retrieve one.

His script can list the versions, download the files of the one it wants, then read the installation settings and shares. Each call reads a single organization.